Delba de Oliveira and Michael Segner, authors of the June 30, 2026 Claude Code article "Loop engineering: Getting started with loops," suggest beginning with the work you already do. Pick one task where you're the bottleneck and ask which piece you could hand off: can you write the verification check? Is the goal clear enough? Does the work arrive on a schedule? With an idea in hand, run the loop, observe results such as where it stalls or over-reaches, and iterate on it.